**Q: When another Claude Code session sends mine a message and it gets held, how do I deal with it in VS Code? And would I know if I missed one?**

Claude Code 2.1.333 (November 30, 2026) added three buttons in VS Code for held messages from other sessions: Deny, Deliver and Always deliver. Use them to decide what happens to the message that is being held.

A held message can expire if it goes unanswered. The same release added a notice in Claude Code for that case, shown when a held message from another session expires unanswered, so a missed message is reported to you.